**My container image is bare-bones. Does Claude API federation need anything in it?**

*We strip our ECS images down hard: no AWS tooling at all. I assumed federation happens entirely outside the container.*

It doesn't. To use Workload Identity Federation with the Claude API, the workload needs either the `aws` CLI or an AWS SDK available inside it. One of the two is enough, so adding an SDK such as boto3 for Python meets the requirement. On the recommended path, that tooling makes the AWS STS `GetWebIdentityToken` call, so check that your AWS SDK version includes the API. The second requirement is an attached IAM role. Both apply whether the workload is an ECS task, an EKS pod, a Lambda function, or an EC2 instance.